Four questions make up a proper review of a SaaS liability cap: whether it reaches indirect and consequential damages or only direct ones, what fee base it is measured against, how it interacts with carveouts (claims left outside the cap), and what the team's playbook says about each dimension. The dollar figure is regarded as the part that matters least, so a single playbook comparison is not enough. This is the liability cap decision procedure in saas-msa-review, a skill in the Commercial Counsel (commercial-legal) plugin of Anthropic's claude-for-legal repository on GitHub.